If the most recent version of an Agent Skill shows up at the top of a versions list and `has_more` is missing, the request used the current Claude Skills API, without the `skills-2025-10-02` header. That shape returns only `data` and `next_page`, with 20 items by default and a `limit` range of 1 through 1,000. The beta sorts versions oldest first, and pagination cursors cannot be carried between beta and current requests.